**Keep PHI out of moved Claude Design projects**

Protected health information (PHI) has to stay out of any project or design system moved from standalone Claude Design to Claude, since the organization's Business Associate Agreement (BAA) doesn't cover moved items. This warning applies to organizations with the HIPAA-ready configuration. Moving projects is still possible for them, on one condition: an owner must first switch on two settings, Artifacts and Design.